`policy-diff`, a skill in the regulatory-legal plugin of Anthropic's claude-for-legal repository, reads its policy library index from `~/.claude/plugins/config/claude-for-legal/regulatory-legal/CLAUDE.md`. If that library is empty, the skill has Claude flag every requirement as "no policy match" by default and append a note explaining why. The note tells the user to add any policies that address the requirements, either by editing that file or by running the command below, and then to re-run the diff.

```
/regulatory-legal:cold-start-interview --redo
```